The model check for async tools in Claude Managed Agents runs when a session is created with `async_tools` enabled, the setting that lets an agent keep working during tool calls. The API checks the agent's model after any overrides. It also checks the model of each predefined agent that the agent lists, even one the session never starts. The advisor's model isn't checked.